Someone learning Claude Code may prefer an interactive lesson with an animated demo over typing questions and reading answers. Claude Code offers lessons of that kind in the terminal. To start them, enter the slash command shown here, `/powerup`, while Claude Code is running in your terminal:

```text
/powerup
```